The macOS Lifecycle Workflow page in the Zoom plugin's video-sdk skill ends with teardown. Its sixth and last operational step for a Zoom Video SDK app is "Stop media and release resources on leave." The page's flowchart finishes the same way, moving from "Leave session" to "Cleanup windows and SDK resources." The Zoom plugin is a partner-built Claude plugin kept in Anthropic's knowledge-work-plugins repository.